**Getting mid-run build output into the conversation**

You want Claude to receive output from a build before the build ends. With async tools on the Claude Messages API, such a result is a progress update, and the sample Python loop sends none. Its collection code notices finished calls only, so step one is teaching that code, `take_finished`, to handle fresh output as well. Step two concerns the rules that apply when a response from Claude isn't stored in `messages`: the function that has to respect them is `add_results`. Editing just one of the two functions isn't enough.